A solo founder is sketching a coding assistant and has listed two dozen custom tools he thinks it needs. Before building them, he wonders how far a much smaller set could go.

Anthropic's April 2026 article on agent harness design advised teams to build applications with tools that Claude understands well, and it offered a result as evidence. In late 2024, Claude 3.5 Sonnet reached 49% on the SWE-bench Verified benchmark, then state of the art, with only two tools. One was a bash tool. The other was a text editor tool for viewing, creating and editing files.

Bash, the article noted, wasn't designed for building agents. Anthropic's point was that it is a tool Claude knows how to use and gets better at using over time. Following that advice, the founder would start from these two general tools rather than his long list.